# How to check whether your organization has the side panel for MCP Apps

Claude's side panel shows an MCP App view next to the conversation, so the user can keep chatting while the view stays open. A view is one rendered instance of the app's UI. The panel isn't available in every organization or conversation, and you can check your access in Claude on the web or in Claude Desktop.

**Before you start**, pick a view that supports the `fullscreen` display mode. In the MCP Apps SDK, the view lists its modes in the second argument of the `App` constructor, as in this TypeScript:

```ts
const app = new App(
  { name: "example-app", version: "1.0.0" },
  { availableDisplayModes: ["inline", "fullscreen"] }
);
```

**Steps**

1. Reload Claude on the web, or reload the main Claude Desktop window.
2. Open your app in a conversation that has the unified Claude experience, in which chat and Cowork are combined. Look at the message box: a choice between **Chat** and **Cowork** means that your account doesn't have the unified experience.
3. Look above the inline view for the expand button. Claude shows this icon so that a user can click it to open the view in the side panel, or full screen where the panel can't open.

**If no expand button appears**, your organization may not have access. Build the app so that it keeps working without the side panel.

One declaration behaves differently without the panel. A view that lists `fullscreen` but leaves out `inline` normally appears as a card in the conversation. In an organization without the side panel, the view itself appears in the conversation.